**`aborted: true` on assistant messages**

`aborted: true` is a marker on assistant messages in the Claude Agent SDK for TypeScript. Version 0.3.214 began setting it on messages truncated by `interrupt()`:

```ts
aborted: true
```

The marker lets a consumer distinguish a mid-stream partial, meaning a message cut off while it was still streaming, from a message that completed.